Saying "update our labour rate" records the figure on the plant's rates page, and setting `MFG_LABOR_RATE` supplies it through the environment. A skill is meant to name both options when it finds no labor rate at all, along with the missing rate itself and the lines it blocks. The line stays blocked, the question is put once, and a yes saves the rate to the rates page so it is never asked again. This is the missing-rate rule of the Claude for Manufacturing plugin.